`client.files.list()` returns the files stored in the Claude Files API. In the Anthropic Python SDK (0.124.0 or later, with no beta header), the result can be iterated directly, and the SDK auto-paginates, meaning that it moves through all pages of results on your behalf. Each item carries `id`, `filename` and `size_bytes`. Listing is a free operation. The Files API is not available on Amazon Bedrock or Google Vertex AI.

```python
import anthropic

client = anthropic.Anthropic()

for f in client.files.list():
    print(f.id, f.filename, f.size_bytes)
```